The CA fingerprint command for a Claude Enterprise MCP tunnel doesn't always show every certificate authority (CA) in service, because the proxy can use an old CA that the command doesn't print. During a tunnel check, add the old fingerprint from your records when two things are true. First, a CA replacement failed or isn't finished, or a CA was lost. Second, a proxy might still serve the old server certificate, and proxies on added hosts count. The Owner helps the engineer with this step.